**One handler for meetings, webinars and Video SDK sessions**

Three Zoom products signal the start of RTMS with different webhook names: `meeting.rtms_started` for meetings, `webinar.rtms_started` for webinars and `session.rtms_started` for Video SDK sessions. Rather than writing three handlers, the Zoom plugin's `@zoom/rtms` AI integration examples accept any of them in one callback and drop every other event with a single guard line. The guard tests membership in an array named `RTMS_EVENTS`.

```javascript
const RTMS_EVENTS = ["meeting.rtms_started", "webinar.rtms_started", "session.rtms_started"];
// first line inside the webhook callback:
if (!RTMS_EVENTS.includes(event)) return;
```